"Should I start a fresh repository for this?" asked a DevOps engineer who had sketched a tool for adding people to teams in the Model Context Protocol (MCP) project. He planned to offer it to the MCP Infrastructure Working Group, which maintains the project's shared infrastructure and automation. The group's charter points the other way: initial work should build on the GitHub repository `modelcontextprotocol/access`, found at https://github.com/modelcontextprotocol/access, and on the existing service repositories. The charter also says that infrastructure that works well should stay in place, and that changes to an existing setup or its ownership should be agreed with its owners. He read through `modelcontextprotocol/access` first and reshaped his idea as an addition to it, to be raised with the people who own it.